Contextual BM25, as built in the Claude Cookbook contextual retrieval guide (September 13, 2024), applies BM25 keyword ranking to two texts per chunk: the raw content and the contextual description Claude generated for it earlier. A keyword counts as a match in either place. The guide's Python code expresses this as an Elasticsearch `multi_match` query over both fields.

```python
response = self.es_client.search(
    index=self.index_name,
    query={
        "multi_match": {
            "query": query,
            "fields": ["content", "contextualized_content"],
        }
    },
    size=k,
)
```